**`MCP_DISCOVERY_CACHE` and `discoveryCache` in Claude Code**

`MCP_DISCOVERY_CACHE` controls Claude Code's discovery cache, which saves remote MCP servers' tool lists between sessions and needs v2.1.221 or later. `MCP_DISCOVERY_CACHE=1` turns it on, and `0` opts out of the gradual rollout. Without either, the cache is off unless that rollout has enabled it for your account; before v2.1.238 it was on by default. The per-server `discoveryCache` field, set to `false`, keeps a single server out:

```json
{
  "mcpServers": {
    "example": {
      "type": "http",
      "url": "https://mcp.example.com/mcp",
      "discoveryCache": false
    }
  }
}
```